To show someone else that they finished Claude Academy's AI Fluency for Small Businesses, a learner can share a verifiable link. The link becomes available in the learner's account after a pass on the course's final quiz, which requires 80% or higher. What appears in the account at that point, ready to view and share, is the completion badge.